**Getting git change counts after an edit (Python Agent SDK)**

Counts of additions, deletions and changes for a file that Claude edited may come back with the result in the Python Agent SDK. They belong to `gitDiff`, a summary that the `Edit` tool's output includes only optionally, so code should allow for its absence. Alongside `additions`, `deletions` and `changes`, the summary carries `filename`, `patch`, `status` (either `"added"` or `"modified"`), and `repository`, the GitHub owner/repo if one is available.

```python
# output is the Edit tool's output dict
diff = output.get("gitDiff")
if diff:
    print(diff["filename"], diff["additions"], diff["deletions"])
```